**If `ANTHROPIC_PROFILE` has a typo, PHP just moves on to the next credential, right?**

Not anymore. Skipping a bad profile was the behavior of earlier versions of the Anthropic PHP SDK. In the release for Claude API version `2026-10-21`, an `ANTHROPIC_PROFILE` that names a missing or invalid profile makes the constructor fail:

```php
// ANTHROPIC_PROFILE names a profile that doesn't exist
$client = new Client(); // throws Anthropic\Core\Exceptions\AnthropicException
```

The variable is third in the lookup that runs when you pass no credential, after `ANTHROPIC_API_KEY` and `ANTHROPIC_AUTH_TOKEN` and before the workload identity federation variables and the active profile on disk. Before upgrading, check your deployments for leftover values. Correct the name, or unset the variable if you want federation or the active profile to be used.